**`claude-desktop/stable`: moving from the offline to the standard package on Linux**

`claude-desktop/stable` is what you install to replace the offline package of Claude Desktop on third-party (3P) with the standard one. First remove your own apt source if the device gets the offline package from it. Next add Anthropic's apt repository, so that `apt` checks the package's signature. Then run the install, and confirm if `apt` lists it as a downgrade:

```bash
sudo apt update && sudo apt install claude-desktop/stable
```

Afterward the app downloads its components from `downloads.claude.ai` again. On Ubuntu 24.04 or later, tasks need `virtiofsd` from your mirror's `universe` component.